**Before I attach a user profile to our workspace: how hard is it to clean up later if the customer leaves?**

Deleting the profile will cost you the workspace. On Claude Platform, a user profile is the `uprof_` record that identifies one end customer's traffic, and you attach it by setting `user_profile_id` in Create Workspace or Update Workspace. To delete a user profile that is attached this way, you first have to archive the workspace, and archiving a workspace can't be undone.

The order is fixed: archive the workspace, then delete the user profile. Since the first step is permanent, decide before attaching whether you are willing to give up that workspace when the profile has to go.